An airline's crew-rostering team runs its MCP tunnel stack for Claude Enterprise on two Kubernetes clusters, deployed with Argo CD and automated sync. An engineer is about to add a route so that Claude can reach the private identity provider during OAuth sign-in. Her plan is to change one cluster's values and let sync handle the rest.

Three rules change that plan. First, the steps for adding the authorization server route are followed on each cluster or host that runs the tunnel stack, so both clusters need them. Second, with Argo CD, automated sync must be turned off for these steps. Third, the last step is to apply the change to the running tunnel stack.

On each cluster, she adds the route under `gateway.config.routes` in the chart values, adjusts the proxy settings that apply, checks the proxy's server certificate, and then applies the change.